Priya studies history by talking with Claude on a train, and halfway through an explanation Claude's spoken answer starts stuttering and drops out. Her phone is at low battery, several other apps are running, and the signal keeps fading. Each of those matches a check for choppy or cut-off responses in Claude's voice mode, the feature for spoken conversations. Voice mode works best on a stable internet connection, so that is the first thing to check. Closing other apps that may be using significant system resources is the second step. The third is power: Priya should make sure the device has enough battery, because voice processing uses more power than text. Charging the phone, closing the extra apps and waiting for a steady connection covers all three.